408 Request Timeout, 409 Conflict, 429 Too Many Requests and 5xx server errors are the statuses that the Anthropic Rust SDK (beta) retries automatically when calling the Claude API. Connection errors and timeouts are retried too. Two exceptions apply. When a response carries an `x-should-retry` header set to `true` or `false`, the SDK obeys that header instead of the status. Some create methods, such as `client.messages().batches().create()`, are retried only after a 429 or a failure to connect.